Why put a load balancer or reverse proxy in the path of Claude API telemetry? The API requires the endpoint of an OpenTelemetry destination to be an HTTPS URL on port 443, and some receivers don't start out that way. Setting the receiver itself to accept HTTPS on 443 is the alternative fix. The case where this comes up is the OTLP/HTTP receiver of an OpenTelemetry Collector, whose default listening port is 4318.